# Questions about sharing Claude Code artifacts

Claude Code artifacts are live, interactive pages published from a session to claude.ai, available on the Pro, Max, Ultra, Team, and Enterprise plans when the other availability requirements are met.

**Can other people see my artifact as soon as it is published?**
No. It is private to you until you share it.

**Where do I share it, and with whom?**
Use the page header. You can leave the artifact private, share it with your organization, or publish it to a public link.

**What kinds of pages are worth sharing?**
A pull request walkthrough with annotated diffs helps a reviewer. A link can replace output pasted into Slack. Other common choices are a dashboard rendered from data the session already pulled, design or implementation options placed side by side, an investigation timeline that fills in during a long task, and a status board that fetches fresh data through MCP connectors whenever it is opened.

**What name will recipients see?**
The artifact's title appears in shared links as well as in your gallery of artifacts on claude.ai. Claude selects the title, along with a browser-tab icon suited to the page, like a chart or a calendar. Ask Claude for a specific title or icon if the ones it picked don't suit your readers.

**Does making an artifact public change how Claude updates it?**
Yes. Unless the session is in `bypassPermissions` mode, Claude Code asks at least once per conversation before it changes a publicly shared artifact, and it asks before each reply to a comment on it. In auto mode the classifier reviews these actions in place of your approval.